Printing Claude's text from streaming events while tools are in use takes a specific path in the Anthropic Go SDK. An event whose `AsAny()` value is an `anthropic.BetaRawContentBlockDeltaEvent` carries a `Delta`, and when that delta is an `anthropic.BetaTextDelta`, its `Text` field holds the text. Below, `tools` is a `[]anthropic.BetaTool` and `params` is an `anthropic.BetaMessageNewParams`.

```go
runner := client.Beta.Messages.NewToolRunnerStreaming(tools, anthropic.BetaToolRunnerParams{
	BetaMessageNewParams: params,
})

for eventsIterator := range runner.AllStreaming(ctx) {
	for event, err := range eventsIterator {
		if err != nil {
			log.Fatal(err)
		}
		switch e := event.AsAny().(type) {
		case anthropic.BetaRawContentBlockDeltaEvent:
			switch delta := e.Delta.AsAny().(type) {
			case anthropic.BetaTextDelta:
				fmt.Print(delta.Text)
			}
		}
	}
}
```

The runner type behind `AllStreaming` is `BetaToolRunnerStreaming`.